Token Weather, the context-window forecast mod for Claude Code in anthropics/claude-code-playground, uses three hooks:

| Hook | What it does |
|---|---|
| `session.start` | Takes a first reading, so the band shows before the first turn. |
| `turn.complete` | Takes a reading after each main-loop turn. Subagent turns are skipped. |
| `ui.render` with `{component: "AbovePrompt"}` | Draws the band as one line. |

Two of the hooks gather usage readings, and the third puts the result in the band above the prompt.